**Ticket triage log: four requests for the team that runs Claude Enterprise MCP tunnels**

Monday's queue held four tickets. This log records the order in which the on-call engineer handled them and why.

**Ticket 1: a connect token was pasted into a public chat.** Moved to the front. A leaked tunnel credential gets a leak response before any expiry or renewal work. The reporter noted that this was an older tunnel, which changes nothing: the rule covers research preview tunnels as well.

**Ticket 2: plan renewals for that older tunnel.** Paused. Its page in claude.ai shows a **Beta** badge, which marks a research preview tunnel. A **Beta token**, or a missing **Connect tokens** section, indicates the same thing. The guidance on upgrading from research preview comes first, and the expiry and renewal procedures come after it.

**Ticket 3: a different tunnel's connect token expires soon.** Scheduled in two steps. A tunnel can hold several connect tokens and several certificate authorities (CAs), so the engineer deploys the new token while the old one is still valid. Only afterward does an Owner or Primary Owner open the tunnel from **Organization settings > Tunnels** in claude.ai and choose **Revoke** in the old token's three-dot menu. A CA is rotated in the same order.

**Ticket 4: add a route, and retire the staging tunnel.** A new route or setting is deployed by applying a change to the install. This install is on Helm, so the engineer noted that its rollout strategy has to change if it must run at the tunnel client limit. The staging tunnel gets removed because it is retired.